**`platform_file_uploaded`, `platform_file_content_downloaded`, `platform_file_deleted`**

Each of these activity types in Anthropic's Compliance API feed corresponds to one file endpoint of the Claude API:

- `platform_file_uploaded` is logged when a file is uploaded via `POST /v1/files`.
- `platform_file_content_downloaded` is logged when file content is downloaded via `GET /v1/files/{file_id}/content`.
- `platform_file_deleted` is logged when a file is deleted via `DELETE /v1/files/{file_id}`.

The entries are listed by `GET /v1/compliance/activities`, whose `activity_types[]` query parameter accepts all three names.